**Am I right that the outreach-composer skill checks drafts for phrases I'd never personally write?**

Yes. The outreach-composer skill in Anthropic's small-business plugin includes the Slop Test, a reference file for screening drafts, and its fourth fast check asks whether a draft holds a phrase the business owner has never used. Claude is told to compare the draft with the never-uses list in the shared voice profile. The reasoning is given in one sentence: "One foreign phrase undoes an otherwise good message." A draft can therefore be sound in every other respect and still fail this check on a single expression that isn't the owner's.